**Decision guide: placing charts in Company 101**

When the initiating-coverage skill from Anthropic's financial-services repository assembles its equity research report in Task 5, the charts made in Task 4 are placed among text reused from the Task 1 company research. Four questions settle each placement in Company 101, the company background on pages 6-17.

**How often does a chart appear?** One chart is inserted for every 200-300 words, for a total of 8-12 across Company 101. The intended result is dense, visually rich pages at 60-80% coverage.

**Which chart suits the text?** The chart matches the subject. The company description gets overview charts, the history gets a timeline, and management bios get an org chart if available. Products, customers, industry, competition and TAM analysis get product portfolio, customer segmentation, market size evolution, competitive positioning and TAM sizing charts respectively. The risk assessment is the exception, because it is formatted as the Investment Thesis & Risks section.

**Where does it go?** The general rule is immediately after the paragraph that discusses the topic. Products & Services, Industry Overview and Competitive Landscape each take a chart after their first paragraph. The last two also take a second chart after the remaining paragraphs, showing industry trends and market share respectively.

**How wide is it?** All files sit in `task4_charts/`. Two are 5 inches wide: `chart_07_org_structure.png` and `chart_17_market_share.png`. The other eight are 6 inches wide:

- `chart_05_company_overview.png`
- `chart_06_company_timeline.png`
- `chart_08_product_portfolio.png`
- `chart_09_customer_segments.png`
- `chart_10_market_size_evolution.png`
- `chart_11_industry_trends.png`
- `chart_15_TAM_sizing.png`
- `chart_16_competitive_positioning.png`